**Q: Ported my tool from TypeScript to Python, kept `structuredContent` in the return dict, and the data vanished. What did I miss?**

The Python `@tool` decorator in the Claude Agent SDK forwards just two keys from the dict your handler returns: `content` and `is_error`. The `structuredContent` object, which a TypeScript `tool()` handler can use to return exact JSON values, is not passed through.

To get JSON to Claude from a Python `@tool` handler, serialize it and return it in a text block:

```python
import json
from claude_agent_sdk import tool


@tool("get_series", "Return temperature data points", {"series": str})
async def get_series(args):
    data = {
        "series": args["series"],
        "unit": "fahrenheit",
        "points": [62.1, 63.4, 65.0, 64.2],
    }
    return {"content": [{"type": "text", "text": json.dumps(data, indent=2)}]}
```

Claude then receives the JSON as the text of that block.